The signing key behind a Claude Platform OAuth (beta) app's credential belongs with its identity provider. The app obtains a JWT from that provider and presents it as a client assertion, rather than issuing or signing one itself. `auth.claude.com` then compares the JWT with the keys registered for the provider's issuer and with what the app's settings specify. Developers who know the OAuth standards will recognize the scheme as a modified form of RFC 7523's `private_key_jwt` method.